**Design note: how long memory data lasts in a Claude Team or Enterprise organization**

A memory entry is a piece of context that Claude saves from a member's chats for use in later conversations. Entries are stored with encryption at rest, and their lifetime is separate from the lifetime of the chats that produced them.

**Deleting a chat.** Removing a conversation, whether by hand or under a retention period, leaves the memory entries generated from it in place. A member who wants an entry gone deletes that individual memory, which is possible only while memory is on.

**Custom retention.** Where the organization has set a custom data retention period that covers chats, the period also applies to current members' memory while the new unified Claude experience is on for the organization. Project memory is excluded. It is deleted when its project is deleted, including when the project is deleted under a data retention period that covers projects.

**Switching memory off.** The organization-level switch isn't a deletion tool. Entries survive it, remain in data exports, and become usable again if an owner turns memory back on. In the meantime users can't view or delete their entries in Settings, and a custom retention period that covers chats continues to apply.

**Incognito chats.** These temporary conversations, opened with the ghost icon when starting a chat outside a project, add nothing to memory and don't show in members' chat histories. They are still data that the organization holds: owners can obtain them through organizational data exports, the organization's data retention policies govern them, and they are retained for at least 30 days for safety purposes.